**Q: I reuse one `access_via` enum for all Claude Security events. Does the ownership transfer event use the same six values as a repository settings change?**

It uses fewer. In the Claude Compliance API feed (GET `/v1/compliance/activities`), `access_via` on `claude_security_scan_project_ownership_transferred` tells you how the actor was authorized, with four values:

- "owner": the person who owned the scan project before the transfer
- "organization_admin": an administrator of the organization's security scanning
- "organization_capability": one of the organization's all-projects capabilities, such as "Manage all projects", which cover every project in their workspace
- "unspecified"

The values "member" and "organization_share", which `claude_security_scan_project_asset_updated` allows, do not exist here. The field is left out when no project relationship was involved.